The same set of pull requests gets different verdicts on different days from a software team's release-audit agent, and nobody can say why.

Their audit runs as a dynamic workflow in Claude Managed Agents (beta): the agent writes a plan of phases, and a new run has a new workflow. Results that differ from run to run are one of three signs that the workflow is worth reading. A second is the first run after a change to the agent's system prompt. A third is a phase that is open while no thread, meaning a helper's separate event stream, is created.

To read it, the team waits until the work is done and no run is open, then sends a `user.message` asking the agent to print the workflow word for word without starting another run. That message is a paid turn.